If two allowed values in a schema are spelled alike apart from letter case, a response from Claude Haiku 5.5 can't be trusted to tell them apart, since its capitalization can stray from the schema. The same goes for all Claude 5.5 and earlier models, including Claude Mythos Preview, when structured outputs are in use. Two habits address it. Give every `enum` entry a spelling that is distinct beyond capitalization, and have the receiving code ignore case, which is to say compare enum values case-insensitively.